Suppose a script already reads Claude Enterprise spend limits and is now extended to pull each member's cost. The spend limit scopes on its key do not cover the new call, since the cost endpoint of the Usage and Cost Analytics API has a scope requirement of its own. A second key is unnecessary: a single Admin API key works for both that API and the Spend Limits API when it has the scopes of each. The primary owner picks those scopes at key creation, and the one that the cost endpoint requires is `read:analytics`.